To target a single MCP tool in Claude Code while leaving the server's other tools untouched, write that tool's full name as the permission rule. The name joins `mcp`, the server and the tool with double underscores, so the `puppeteer_navigate` tool of the `puppeteer` server becomes `mcp__puppeteer__puppeteer_navigate`. When the goal is the entire server instead, either `mcp__puppeteer` or the wildcard `mcp__puppeteer__*` works. The two general patterns are `mcp__<server>__<tool>` for one tool and `mcp__<server>__*` for all of them.

```json
{
  "permissions": {
    "allow": ["mcp__puppeteer__puppeteer_navigate"]
  }
}
```